A small chain of dental clinics wants to remind patients about appointments by text, and the office manager, Priya, already works in Claude most of the day. She wonders whether Claude can reach a messaging service directly.

Sent is a connector listed in the Claude marketplace on claude.com. It lets Claude send and manage customer messages across three channels: SMS, WhatsApp and RCS. Its listing describes it as a way to build and manage production messaging agents and workflows, and it names notifications, reminders, alerts and one-time passcodes (OTP) among the uses. Appointment reminders fall under that list. Priya would start with the "Add to Claude" link on the Sent listing, which connects Claude to Sent so that Claude can send the text messages.